A member who tries to share an artifact publicly, rate a response with a thumbs down, or ask Claude something in Slack can hit the same cause on Claude Enterprise. Once the organization uses customer-managed encryption keys (CMEK), artifact sharing is limited to people within the organization and ratings are off. Requests to Claude in Slack are declined even where an admin has enabled that product.